**`connection_status` and `last_revoked_reason.type` take different fallbacks**

`connection_status` reports a customer's link state in Linked billing, part of Claude Platform OAuth. When it's `null`, or when its `type` is one your code doesn't recognize, treat the state as unknown. `last_revoked_reason.type` has its own fallback: a value you don't recognize is handled as `other`. The two rules apply to back-end code and agents that read these values. Because Claude Platform OAuth is a Beta Service, its endpoints, parameters, and behavior can change.